**Q: After running OpenSSL for my Claude MCP tunnel I have `ca.crt`, `ca.key`, `tls.crt` and `tls.key`. Which one goes into the Console?**

Upload `data/ca.crt`, the CA certificate. On the tunnel's detail page in the Claude Console, click **Add certificate**, then either upload that file or paste its contents. The **Needs certificate** badge beside the tunnel's name disappears once it is added.

Here is how the files relate. In MCP tunnels on Claude Platform (research preview), the tunnel's proxy terminates the inner TLS connection with a server certificate signed by a CA that you control. In the quickstart, `tls.crt` and `tls.key` are that server certificate and key, which the proxy's config points to, while `ca.crt` is the authority that signed it.